A neuroscience postdoc has brain samples that were sequenced in separate runs, and she wants to combine them into a single analysis. Her question is where to tell the model which run each cell came from. The scvi-tools skill in Anthropic's bio-research plugin treats batch information as a critical requirement: for integration, specify `batch_key`.

The place to do it is the setup call that registers the AnnData object, `adata`, with the scVI model before training:

```python
scvi.model.SCVI.setup_anndata(adata, layer="counts", batch_key="batch")
```

Here `batch_key="batch"` names the field that holds the batch labels, which in her case would be the sequencing runs. The same call includes `layer="counts"`, which points to the layer holding raw integer counts, since scvi-tools models require those as well. One line thus supplies both the counts and the batch information.